**Why an inactivity timer misses a hung stream**

An inactivity timer ends a request after a period of silence, which makes it unreliable for stopping stuck cases in a Claude API eval. A hung streaming connection can go on emitting keepalives indefinitely, so the silence never comes. Only a hard wall-clock ceiling on the total time of a case, independent of stream liveness, gets the worker slot back. When the ceiling fires, the attempt is written to the `errors.jsonl` sidecar file as a timeout and is never scored as zero.